**Q: A colleague mentioned that Botify MCP has a set of batch tools, and she thought there were four. Is she right, and what are they called?**

A: She is right. Botify MCP, the Claude marketplace plugin that brings your GEO and SEO data from Botify into Claude, includes four batch tools among the 24 tools on its listing. Their names are `batch_run`, `batch_sample`, `batch_status` and `batch_cancel`, and each begins with the prefix `batch_`. The marketplace listing names these four tools without describing their parameters or explaining how they are used together.